**Including prompt content in Claude Code's OpenTelemetry events**

By default, a telemetry backend receiving Claude Code's `claude_code.user_prompt` events sees that a prompt was submitted but not what it said, because the content is redacted. Exporting the actual wording takes one more environment variable alongside the telemetry settings:

```bash
export CLAUDE_CODE_ENABLE_TELEMETRY=1
export OTEL_LOGS_EXPORTER=otlp
export OTEL_LOG_USER_PROMPTS=1
```

Note that response text follows this variable as well unless `OTEL_LOG_ASSISTANT_RESPONSES` is set. With `OTEL_LOG_USER_PROMPTS=1` in place, the content arrives in the event's `prompt` attribute.